**Messages calls recover from a 503, agent creation doesn't**

*Odd thing during an outage: `client.Messages.New()` quietly recovered from server errors, yet `client.Beta.Agents.New()` failed on the first one. Same client from the Anthropic Go SDK. Aren't the retry rules global?*

They differ by method. Most methods, `client.Messages.New()` included, retry connection errors, timeouts, 408 Request Timeout, 409 Conflict, 429 Too Many Requests and 5xx server errors.

Some create methods, such as `client.Beta.Agents.New()`, are stricter so that a retry can't produce a duplicate resource. They retry only on a 429 response or when the SDK couldn't connect and therefore never sent the request. After a server error, or a connection that dropped or timed out once the request was sent, the resource might already exist. Check for it before you call the method again.